Work items still running when a self-hosted Claude Managed Agents webhook handler (beta) goes down need time to upload modified memory files and clear away their store directories. In Python, give them that time by recording each work task in a set, where `run_queued_work()` is the coroutine that drains the queue:

```python
task = asyncio.create_task(run_queued_work())
inflight.add(task)
task.add_done_callback(inflight.discard)
```

From the host's shutdown hook, call `task.cancel()` on every member, then wait for them to wind down with `await asyncio.gather(*inflight, return_exceptions=True)`.